**Briefing for organization admins: Claude API beta errors that trace back to the organization**

Some failures in the Claude API beta reflect the state of the organization. These five are ones that developers may bring to an admin.

**IP allowlist.** Where the organization's IP allowlist is enforced, a request from an address outside it, or from an unknown address, receives HTTP 403 and `ip_not_in_allowed_range`. The details object is `BetaIPNotInAllowedRangeErrorDetails`.

**MCP servers.** Once an admin turns off MCP servers in the Console, requests cannot use `mcp_servers`. Those that try get HTTP 403 with `organization_mcp_servers_disabled` and a `BetaOrganizationMCPServersDisabledErrorDetails` object.

**Remote sessions.** The third 403 code is `remote_sessions_not_enabled`, which reports that remote sessions are not enabled for the organization. It comes with `BetaRemoteSessionsNotEnabledErrorDetails`.

**Network rules.** An organization's network rule can block requests to a host or require approval for them. Either kind of rule, when it applies to a host in the request, produces `credential_host_restricted`. The status here is HTTP 400, and the details type is `BetaCredentialHostRestrictedErrorDetails`.

**Google Cloud ownership.** The code `gcp_project_not_verified` means the organization has not proved that it owns the Google Cloud project holding the key or bucket. It is an HTTP 400 error with the details object `BetaGCPProjectNotVerifiedErrorDetails`, and its message names the field.